**How do I tell the delete call which invite I mean?**

*New to the Claude API here. When deleting an organization invite, do I identify it by the person's email address, or by something else?*

You identify it by the invite's ID. The Claude API's Delete Invite endpoint (beta, organization endpoints) has exactly one path parameter, `invite_id`, a string holding the ID of the Invite to delete. A path parameter is a value written into the URL itself, so the ID becomes the last segment of `/v1/organizations/invites/{invite_id}`. With a sample ID, the request line reads:

```
DELETE /v1/organizations/invites/invite_015gWxCN9Hfg2QhZwTK7Mdeu
```

That request deletes the pending invite carrying this ID.